**Q: When I ask the Email Agent Demo for a new one-click action, does Claude just need to know which operation I want?**

The operation is only one of four things. Before writing an action template, the action-creator skill in Anthropic's Email Agent Demo tells Claude to parse the request for all of these:

- **User context** covers who the user's specific vendors, customers or teams are.
- **Operation** is the specific action needed, such as sending to ACME Corp or forwarding to the engineering team.
- **Parameters** are what varies per execution, such as invoice number, priority level or days old.
- **Frequency** is how often the user will use the action.

Writing the template file comes after this step.